**Q: A teammate says the apps in Anthropic's `claude-agent-sdk-demos` repo are finished products we can put straight on a server. True? And how do I choose among them?**

Your teammate has the purpose wrong. The applications in `claude-agent-sdk-demos` (github.com/anthropics/claude-agent-sdk-demos) are Claude Agent SDK demos meant for local development. They are complete and runnable, and they span a range from an email client to a multi-agent research system. To choose, compare each demo's shape with the thing you're building and clone the one that matches. Someone building an agent that works with mail would look at the email client, while someone coordinating several agents would look at the research system.